**Fund Admin's gl-recon skill: can it handle daily recs as well as month-end?**

It can. The `gl-recon` skill in the Fund Admin plugin for Claude is meant for both daily and month-end reconciliation, and it runs for either a trade date or a period. Its task is to reconcile the general ledger (GL) to the subledger. Matching happens at the position level or at the transaction level. Where the two records disagree, the skill surfaces the mismatch as a break, and it classifies every break by its likely cause. For following one of those breaks back to the originating transaction or posting, the plugin offers a different skill called `break-trace`.